**Running Claude Fable 5.2 at `high` effort with a "skip the deliberation" line in the prompt. Should I word it more forcefully?**

Delete it and lower the effort level instead. On Claude Fable 5.2, a line such as "answer directly without deliberating" doesn't stop the model from thinking at `medium` effort and above, which includes your `high` setting. The habit probably comes from Claude Fable 5.1, which usually followed instructions like that.

Effort is the control that sets how much Claude Fable 5.2 thinks, along with how many tool calls it makes, how long a turn takes, and how many tokens it uses. Step it down from `high` and test the result against your own evals.